A biology graduate student plans to annotate preprints during a long train ride with patchy signal. Her laptop is several years old, and she wants to know what it needs before she leaves.

For the PDF Viewer plugin (`pdf-viewer`) in Anthropic's knowledge-work-plugins GitHub repository, two requirements matter to her. The first is Node.js version 18 or later; the plugin's PDF server runs on her own machine via `npx`. If her laptop has an older Node.js release, she needs to update it.

The second is internet access for remote PDFs, such as papers from arXiv or bioRxiv. The plugin opens PDFs either from local files or from academic sources like these, and the stated internet requirement applies to the remote ones. Opening a bioRxiv paper directly from the site with `/pdf-viewer:open` therefore depends on her having a connection at that moment.